The GitHub Enterprise App is your organization's connection between claude.ai and your GitHub Enterprise host. On a Team or Enterprise plan, organization sync, which distributes plugins listed in a marketplace repository, accepts a private plugin source on your organization's GitHub Enterprise host when the GitHub Enterprise App is installed on the repository that holds that source.